**zoom-meeting-sdk-windows: build and abstract class errors**

The zoom-meeting-sdk-windows skill in the partner-built Zoom plugin (anthropics/knowledge-work-plugins) names causes for two common failures in Zoom Windows Meeting SDK projects. It traces build errors to SDK header dependencies such as `uint32_t` and `AudioType`, covered in `troubleshooting/build-errors.md`. It traces abstract class errors to missing virtual method implementations. The interface methods reference, `references/interface-methods.md`, lists the required virtual methods as 6 auth plus 9 meeting methods.